**Bouncing ball for Slack: which easing curves?**

Two of them, according to Anthropic's slack-gif-creator skill. An easing curve shapes motion so that it is not linear, and the skill applies one through the `interpolate()` function from `core.easing`. The fall uses `easing='ease_in'`, which accelerates, and the landing uses `easing='bounce_out'`. A landing call looks like this, where `t` is progress from 0.0 to 1.0:

```python
from core.easing import interpolate

t = i / (num_frames - 1)
y = interpolate(start=0, end=400, t=t, easing='bounce_out')
```

The skill's bounce concept also applies gravity, which is done by increasing the object's y velocity on each frame.